**Can I narrow Claude API access from GKE to a particular cluster or node pool, beyond matching the service account?**

Yes. With GKE Workload Identity bound to a Google service account, an identity token requested with `format=full` carries three additional claims: `google.compute_engine.project_id`, `google.compute_engine.zone`, and `google.compute_engine.instance_name`.

In Anthropic's Workload Identity Federation (WIF), a federation rule matches incoming tokens to an Anthropic service account. The rule's `condition` matcher takes a Common Expression Language (CEL) expression, and you can reference those claims there to scope access to a specific cluster or node pool. This example checks the project:

```text
claims.google.compute_engine.project_id == "my-project"
```

Inside the expression, the claim name is prefixed with `claims.`. Make sure the pod's metadata request includes `format=full`, so the token contains the values your condition reads.